`org_pin_api_key_conflict`, `org_verify_failed` and `org_pin_mismatch` are values of `startup_failure_reason`, the TypeScript Agent SDK result field (v0.3.274 or later) that says why Claude Code refused to start.

- `org_pin_api_key_conflict`: managed settings require a first-party or Cloud gateway sign-in, but an API key, auth token, or `apiKeyHelper` is configured instead.
- `org_verify_failed`: the sign-in's organization couldn't be verified against the pin, for example after a network failure or a revoked token.
- `org_pin_mismatch`: the sign-in belongs to an organization that the pin doesn't allow.